**Ctrl+C in Claude Code**

Ctrl+C cancels the current generation in Claude Code, the coding agent that reads a repo, edits files and runs commands. It is the way to stop the agent in the middle of a task. After pressing it, tell Claude what to do instead. There is no need to start the conversation over.